**Omitted versus `null` in anthropic-sdk-ruby requests**

Because the Claude API does not read a `null` value the same way as a missing key, CLAUDE.md in anthropics/anthropic-sdk-ruby asks contributors to leave unwanted keys out of a hash entirely. Overrides follow the same logic: a `nil` override should delete the key, which `Hash#merge` does not do, so merging is the wrong tool. The trap exists because any key set even once, including to `nil`, is retained by request hashes and by `BaseModel#to_h`, and then goes out as `null`.